Enterprise Data Controls is neither Enterprise Frontier Safeguards (EFS, in beta) nor Zero Data Retention (ZDR), because Anthropic continues to store the workspace's Sealed Safety Data, the encrypted prompts, responses, and model reasoning. It is a set of features for EFS-eligible workspaces that use Anthropic-managed storage instead of EFS. Such a workspace can use a customer-managed key (CMEK). On Claude Platform, it can also turn off Anthropic Human Review, the review of automated monitoring findings by a small Anthropic team.